**I'm new to the Docusign plugin for Claude. Am I right that it has separate tools for users and for the account?**

You are right. Among the 24 tools on its Claude marketplace listing, the Docusign plugin has four that concern users and accounts. Three of them are named for users: `getUserInfo`, `getUser` and `getUsers`. The fourth, `getAccount`, is named for the account. Take care with the two that look nearly identical, since the singular `getUser` and the plural `getUsers` appear as distinct tools. All four names start with "get", and they are the first four entries in the plugin's list of tools.